**Work required before SEP-3398 reaches Final**

SEP-3398 (Release Cycle Updates) for the Model Context Protocol (MCP) was accepted on 2026-10-14. Four items are required before Final status:

1. Update SEP guidelines and Working Group guidance on sponsorship, upstream submission, review scheduling, voting, and transition handling.
2. Publish release-cycle documentation and the first calendar, with exact UTC deadlines and review meetings.
3. Set up the public SEP review queue (https://voting.modelcontextprotocol.io/p/seps), publish the SDK readiness summary, assign their maintainers, and record initial release-manager appointments.
4. Publish a release checklist covering freeze scope, emergency approvals, SDK milestones, publication, and handoff.